Workload identity binding, conditional access and audit logging at the identity provider still matter after a team moves its Claude API authentication to short-lived tokens. A brief lifetime reduces the damage from a leaked token, yet the strength of the whole arrangement is capped by the provider whose signature is on the JWT. Those provider-side controls supply defense in depth, and they belong alongside Workload Identity Federation, which does not provide full security alone.